**Worked example: two longer answers that passed a RAG evaluation**

The Claude Cookbook guide on retrieval augmented generation (RAG), published July 2, 2024, recorded an end-to-end evaluation with Claude 3 Haiku answering and Claude 3.5 Sonnet judging. Each Generated Answer was compared with a reference Correct Answer, written for Claude 3-era models.

**Case 1: images.** The reference said that images were sent to Claude base64-encoded as part of the API request, in one of four formats: JPEG, PNG, GIF or WebP. The generated answer covered the encoding, the placement in the request and the same four formats, then added implementation details. It passed.

**Case 2: Claude for Sheets.** According to the reference, a user could get started by making a copy of Anthropic's pre-made Claude for Sheets workbook template. The generated answer said so and also covered installation and API key setup. The verdict, shortened here, arrived as XML:

```xml
<content>
<explanation>The Generated Answer is correct. While it provides more detailed steps than the Correct Answer, ...</explanation>
<is_correct>true</is_correct>
</content>
```

A `<content>` element wraps two children: `<explanation>`, which gives the judge's reasons, and `<is_correct>`, whose value is `true` or `false`.

**What the cases share.** Claude 3.5 Sonnet checked two things each time: whether the key information of the reference was present, and whether anything contradicted it. Added material and changed phrasing did not cost either answer its `true`.